Describing an HTTP header for a remote MCP (Model Context Protocol) server means writing a small JSON object. For an API key header, that object can give the header's name in `name`, explain it in `description`, and set the flags `isRequired` and `isSecret`:

```json
{
  "name": "X-API-Key",
  "description": "API key for authentication",
  "isRequired": true,
  "isSecret": true
}
```

In the `server.json` file published to the MCP Registry, which is currently in preview, objects like this one are collected in an array. That array is the value of the `headers` property on a `remotes` entry.